Anthropic's oncall-kit, a reference implementation for putting Claude in an incident channel, states that **Claude is never in the detection path**. The team's existing deterministic alerting stays the source of truth: PagerDuty or an equivalent tool fires alerts into the alert channels, and page-worthy alerts page humans directly, exactly as before. Claude's standing role begins after that point, watching the alert channels and triaging whatever fires.